`claude_artifact_duplicated` is the Claude Compliance API activity for a user duplicating an artifact they could view into a new artifact that they own. The `actor` is the user who created the copy, and the copied artifact is not modified. `claude_artifact_id` is the tagged ID of the new artifact, which is independent of the original. `source_claude_artifact_id` is the tagged ID of the artifact that was copied, and the optional, nullable `source_claude_artifact_version_id` gives the version that was copied.